**Q: Which part of Anthropic's Month-End Closer managed agent can actually see the general ledger, and what else is it allowed to do?**

That is the `rollforward` / Orchestrator tier, the middle one of the three isolation tiers in the Month-End Closer template (repository anthropics/financial-services). It is the only tier with a connector, internal-gl, and that connector is read-only. The other two tiers, `ledger-reader` and `poster`, have none. Its tools are `Read`, `Grep`, `Glob` and `Agent`; `Write` and `Edit` are not among them, since those sit with `poster`. This tier also does not touch untrusted documents, which in this template means supporting invoices and vendor statements. Those are handled by `ledger-reader`.